**Session retention in Claude Desktop on third-party (3P): what it deletes**

Session retention is a feature of Claude Desktop on third-party (3P), the form of Claude Desktop that routes model inference through an organization-configured provider. It automatically removes idle sessions from people's devices once a number of days chosen by the admin has passed. Three kinds of session are covered: chat, Cowork and Code. According to Anthropic's Sep 10, 2026 changelog, the deletion is permanent, and it also takes the files that the app stored for those sessions.